At a regional library network, one team maintains the shared tool server and another owns the patron-help agent. The server team plans to add a tool that waives overdue fines. The agent's owner assumes that it stays out of reach until the agent definition is edited.

That assumption is unsafe on Claude Managed Agents for Amazon Bedrock (beta). MCP servers there are AgentCore Gateways, and an MCP toolset's permission policy covers tools that its gateway adds later. Under `auto`, the default where it is available, the new tool can run without your approval.

If a librarian must approve calls, set `{"type": "always_ask"}` in the toolset's `default_config.permission_policy` and on each `configs` entry that names another policy. An update replaces the agent's `tools`, so send everything you want to keep. It doesn't reach existing sessions, so archive them and start new ones.